`EnvironmentWorker` wraps the poll, dispatch and tool-execute loop for a self-hosted Claude Managed Agents environment, where tools run on your infrastructure. This Anthropic SDK class has two entry points that differ in lifetime and in polling. `.run()` is always on and loops until it is cancelled. `.handle_item()`, also written `.handleItem()` or `.HandleItem()` according to the SDK language, takes care of one work item that was claimed beforehand, and it never polls the work queue.